# Support reply: a failed model request, then a rejected follow-up message

*A developer reported that a session with async tools in Claude Managed Agents (beta, header `managed-agents-2026-04-01`) showed `model_request_failed_error` on its stream. A script inside the agent's environment then sent a `user.message` event to resume the work, and the API rejected it.*

Two separate problems may be involved, so here they are in turn.

The stream error doesn't identify its cause by type alone, because other failed model requests share `model_request_failed_error`. With async tools, add two possibilities to your usual checks: the Messages API refusing async tools for the thread's model or your organization, and your workspace not allowing the session's inference geography.

Check the workspace setting directly, since the error's message doesn't name the geography. While the geography is disallowed, a `user.message` event gets a 400, and an answer to a call might get the same error. You can still interrupt the agent during that time. To recover from the stream error, allow the geography again and then send a message.

The rejected message has another likely explanation: the credential on the request. If it is one that Anthropic issued to the agent's environment, or one that Anthropic limited to a single session, the API rejects a `user.message` event with a 403 or a 400. Move the resume logic out of the environment and send the message from your application.

Because a 400 fits both the geography and the credential cause, fix the sender and confirm the geography before retrying.